**Q: After a Compliance API delete, where in the response do I find which project document was removed?**

Read `claude_project_document_id`. In the response from the Compliance API's Delete project document endpoint, this string field holds the ID of the project document that was deleted. The request itself names the document through the `document_id` path parameter in `DELETE /v1/compliance/apps/projects/documents/{document_id}`, using a tagged ID such as `claude_proj_doc_abc123`. The response also includes an `id` field with the same value, but `id` is deprecated, which makes `claude_project_document_id` the field to log or match against the ID you sent.